The head of sales at a software vendor learns that her company may buy a smaller firm, and she asks whether the two already sell to the same buyers and whether that helps or hurts. The Customer Overlap bucket of S&P Global's Corporate Development (Corp Dev) tear sheet, one of three buckets in its Strategic Fit Analysis, addresses this. It asks whether the target's customers also buy from the acquirer or from the acquirer's industry. According to the skill's reference file, the effect runs both ways: shared customers make cross-selling easier, but they also bring a risk of channel conflict. Claude is told to name the shared relationships and explain their implications, within 2-3 sentences of reasoning.